Aiko has just moved her game studio's staff onto team-specific permissions, and the only check so far was one engineer saying that everything works. One happy user covers a single case.

After migrating members to custom roles on Claude Enterprise, verification should cover both states of a feature and several edge cases:

- **Restricted state:** log in as, or ask, a member who shouldn't have a feature like Cowork. It should be greyed out with "Contact your admin to request access to this feature."
- **Granted state:** confirm that a member who should have the feature sees it working normally.
- **Edge cases:** test members in multiple groups, members with no group, and new members joining via SSO.

The no-group case matters because a "Custom" member outside every group has no custom role permissions. Role changes may take up to 15 minutes to take effect.